**What does "Check running" mean on the Risk detection page? I'm new to self-hosted Claude Managed Agents and worried that something hung.**

It's the normal status while a risk detection check is in progress. The page in your server's console displays **Check running** until the check ends, and a check can take several minutes, so a wait of that length isn't a sign of trouble.

When the check finishes, the page lists one row for each risk and agent, with high risk first. If something goes wrong, look for an error on that page, and take it to the risk detection troubleshooting guide.